`re`, Python's regular expressions library, splits Claude's ticket classification into its parts in Anthropic's ticket routing example. The prompt asks Claude to wrap each part in XML tags, and `summary_and_intent` holds the reply text:

```python
import re

summary_match = re.search(
    r"<summary>(.*?)</summary>", summary_and_intent, re.DOTALL
)
summary = summary_match.group(1).strip() if summary_match else ""
```

Swapping the pattern for `<intent>(.*?)</intent>` yields the intent in the same way. If a tag is absent from the reply, the corresponding value becomes an empty string.